**How many times does Claude Code retry a failed API call under the Python Agent SDK? Can I set it to 50?**

The default maximum is `10` retries, controlled by the `CLAUDE_CODE_MAX_RETRIES` environment variable. The value is capped at `15`, so 50 is beyond the limit. The exception is a run with `CLAUDE_CODE_RETRY_WATCHDOG` set on Claude Code v2.1.199 or later, where the cap doesn't apply.

Retries don't share a single time allowance. Every retry receives its own `API_TIMEOUT_MS` window, which is how long an attempt may wait for response headers (default `600000` milliseconds). To fail sooner, lower both values through `ClaudeAgentOptions.env`:

```python
from claude_agent_sdk import ClaudeAgentOptions

options = ClaudeAgentOptions(
    env={"CLAUDE_CODE_MAX_RETRIES": "2", "API_TIMEOUT_MS": "120000"},
)
```